**Who authored the skill decides how you point to it**

Authorship determines how an agent in Claude Managed Agents (beta) references a skill, which is a reusable, filesystem-based package of expertise. If Anthropic wrote it, a short name is enough, `xlsx` for instance, and it is called a pre-built Anthropic skill. If your own organization built it with the Skills API, you supply the `skill_id` that API assigned and may add a `version`; this is a custom skill. A custom entry in the agent's `skills` array looks like this in the TypeScript SDK:

```ts
{ type: "custom", skill_id: "skill_abc123", version: "latest" }
```